**I assumed I could put any Claude model in the advisor tool's `model` field, and that it all gets charged at my main model's price. Right?**

Neither assumption holds. In the Claude Messages API advisor tool (beta, header `advisor-tool-2026-03-01`), the model running your request is the executor, and the model it consults for guidance is the advisor. The ID in the tool's `model` parameter has to make a valid pair with that executor, so confirm compatibility before choosing. One working combination is `claude-sonnet-5` as executor with `claude-opus-5-6` as advisor.

Billing follows the model that does the work. Each advisor call is charged at the rates of the advisor model. In that example, the consultations cost `claude-opus-5-6` rates, while the bulk of the token generation happens at `claude-sonnet-5` rates.